Questions at a public library's catalog assistant go to different Claude models depending on difficulty. Each model on the routing list has to be able to reason and then search the catalog, so the developer needs to know which IDs qualify.

On Claude Platform this is thinking with tool use, and these models support it:

- Opus: `claude-opus-5-6`, `claude-opus-5-5`, `claude-opus-5`, `claude-opus-4-8`, `claude-opus-4-7`, `claude-opus-4-6`, `claude-opus-4-5-20251101`
- Sonnet: `claude-sonnet-5-6`, `claude-sonnet-5-5`, `claude-sonnet-5`, `claude-sonnet-4-6`
- Haiku: `claude-haiku-5-5`, `claude-haiku-4-5-20251001`
- Fable: `claude-fable-5-2`, `claude-fable-5-1`, `claude-fable-5`
- Mythos: `claude-mythos-5-2`, `claude-mythos-5-1`, `claude-mythos-5`, `claude-mythos-preview`

A routing table that pairs `claude-haiku-5-5` with `claude-opus-5-6`, for example, keeps the feature on both paths. Two entries carry a date suffix, `claude-opus-4-5-20251101` and `claude-haiku-4-5-20251001`, and the developer copies them as written.